**`stream_ingestions` endpoints in the Zoom Video SDK API**

`/videosdk/stream_ingestions` is the Zoom Video SDK API path for stream ingestions, where GET lists them and POST creates one. Adding `{streamId}` targets a single ingestion for GET, PATCH or DELETE. A further GET endpoint under a session's path lists the streaming ingestions of that session.

```
GET    /videosdk/stream_ingestions
POST   /videosdk/stream_ingestions
GET    /videosdk/stream_ingestions/{streamId}
PATCH  /videosdk/stream_ingestions/{streamId}
DELETE /videosdk/stream_ingestions/{streamId}
GET    /videosdk/sessions/{sessionId}/stream_ingestions
```